**We already send `server-side-fallback-2026-06-01` to the Claude API. Do we need a second header for fallback credit?**

No, that header is enough on the Claude API. Fallback credit, the Messages API beta that discounts a retry of a refused request on another model, is enabled by any single one of these four beta headers:

- `fallback-credit-2026-07-01`
- `server-side-fallback-2026-07-01`
- `fallback-credit-2026-06-01`
- `server-side-fallback-2026-06-01`

The same four choices apply on Claude Platform on AWS, Claude Models on Google Cloud (Anthropic managed) and Microsoft Foundry. One header suffices, so there's no need to stack them. Check again before moving to Amazon Bedrock, Amazon Bedrock (bedrock-runtime) or Claude Models on Google Cloud (Google managed), where only the two `fallback-credit-*` headers are listed.